**How sandboxed code might get past a domain allowlist**

An allowlist decision based on a client-supplied hostname, with the encrypted traffic left unexamined, leaves a gap: techniques such as domain fronting can potentially carry a connection to a host that was never allowed. Putting a TLS-terminating proxy in the path, one that inspects the traffic, gives stronger guarantees when a Claude Code or Agent SDK deployment needs them. The gap matters for anyone using sandbox-runtime, because hostname-based enforcement without TLS termination or inspection is the default behavior of its proxy.